**Q: How do I check effort after Claude Code swaps models on me?**

Use these two commands inside the session:

```
/effort status
/effort
```

The first, `/effort status`, shows the effort level set for your session after a fallback. The second, `/effort`, changes it.

Checking is useful because the level may not be the new model's default. After a safety flag, Claude Code keeps the level that the flagged request ran at: a session on Opus 5.5 at its default `medium` that falls back to Opus 4.8 remains at `medium`, even though Opus 4.8 defaults to `high`. Once you choose a level yourself, the flagged request's level no longer carries over.